**Q: Writing a Claude Code skill. I think I can use `displayName` or `display_name` in the frontmatter instead of `display-name`. Correct? And what if my YAML is broken?**

Correct. Claude Code 2.1.186 made the skill frontmatter keys `display-name`, `default-enabled`, `fallback` and `metadata.*` accept kebab-case, snake_case and camelCase, so all three spellings of those keys work. Frontmatter here means the YAML block in a skill's `SKILL.md` file.

The same release improved what happens when that YAML is malformed. Instead of failing silently, Claude Code loads the skill body with empty metadata. The skill's body still loads, but without the values from its broken frontmatter.